Nothing prints after Mei's lecture-capture tool tries to sign in to Zoom. She can't tell whether her handler never runs or runs and does the wrong thing.

The Zoom plugin's troubleshooting guide for the Windows Meeting SDK (in `anthropics/knowledge-work-plugins`) offers two ways to check whether callbacks, the methods the SDK calls when events occur, are being reached. The first is debug output inside the callback, printing the `AuthResult ret` code:

```cpp
void AuthServiceEventListener::onAuthenticationReturn(AuthResult ret) {
    std::cout << "[DEBUG] onAuthenticationReturn called! Code: " << ret << std::endl;
    // Your logic here
}
```

The second is setting debugger breakpoints in `onAuthenticationReturn()` and `onMeetingStatusChanged()`. The outcome splits the diagnosis in two. Breakpoints that are never hit point to a message loop issue. Breakpoints that are hit while the code is wrong point to a logic issue.